**How do I move between matters in the litigation-legal plugin, and can I work with no matter selected at all?**

Both are handled by the `matter-workspace` skill in anthropics/claude-for-legal, and both change one line in the practice-level CLAUDE.md, the file that holds your practice profile. To make a matter active, use `switch` with its slug:

```
/litigation-legal:matter-workspace switch vendor-xyz-nda
```

Claude updates the `Active matter:` line to point at that matter. To step away from every matter, run:

```
/litigation-legal:matter-workspace none
```

That sets the same line to `none — practice-level context only`, which detaches you from any matter so the plugin works from practice-level context alone.